Two sales trainers share a skill that includes a PowerPoint deck and a Word template. On Dana's computer it saves without trouble. On Leo's, which hasn't been updated in a while, Claude Desktop won't save it.

The app version can explain the difference. Their company uses Claude Desktop on third-party (3P) with skill scanning on, so a model reviews each skill that a user saves. The scan can't open certain files: compiled programs, Word, Excel, or PowerPoint files, databases, and archives such as `.tar.gz`. Before Claude Desktop 20.3155.0, the app doesn't save a skill that contains any of them. From 20.3155.0 on, it saves the skill, although the contents of those files remain unchecked. If Leo's app is older than 20.3155.0, it refuses the skill as long as it holds such files, and moving to 20.3155.0 or later lets the save go through.